**Q: Time is short and I can only trial two Claude models on a slice of our document-extraction jobs. Random sample, or something smarter?**

Take the hardest tenth of your jobs and compare the models on those. The cost of a workload on Claude Platform is driven by its tail, meaning the small group of difficult tasks, so a comparison on the median job tells you little about the bill. The tail holds the tasks a cheaper model fails, and it absorbs the money even when every task succeeds. Anthropic saw this on a 20-problem WideSearch run, where two problems accounted for 43% of the spend. Run both candidates on your hard extractions and record cost per completed task for each.